**`mcp-client-2026-11-21` in the Anthropic Java SDK**

`mcp-client-2026-11-21` is the beta header to send, in place of earlier MCP (Model Context Protocol) beta headers, for images in MCP tool results. The Anthropic Java SDK added this support in version 3.25.0 on 2026-12-18. In the beta types, the items of `mcp_tool_result` content became text or image blocks. Code written on the assumption that every item is text needs to check each item's type.